Care relies on human relationships, trust, judgment, and dignity, none of which AI can replace, and it ranks among the economy's fastest-growing and most essential sectors. Those are the grounds one National Domestic Workers Alliance leader gave Anthropic for saying that domestic and care jobs belong in conversations about AI disruption, where they seldom come to mind first. The claim belongs to Alistair Stephenson, the alliance's Chief Strategy and Impact Officer.